`state.json` and `roster.json` both received protection against older Claude Code versions in the research-preview agent view. In v2.1.195, an older version stopped dropping newer sessions' `state.json` fields and stopped hiding those sessions from `claude agents`. In v2.1.200, an older version that rewrote the session list in `roster.json` began preserving fields written by a newer version. As a result, sessions started by the newer version kept accepting input after the supervisor, which manages background session processes, restarted.